`tools.mcp_toolset.default_config` is the resolved default configuration for all tools from an MCP server in the `anthropic_beta_bedrock_agent` data source. That data source belongs to the Anthropic Terraform provider, which is in public beta, and represents a Managed Agents agent on Amazon Bedrock. The schema has two read-only attributes: the Boolean `enabled`, and `permission_policy`, which is the permission policy for tool execution.

```text
tools.mcp_toolset.default_config
  enabled            (Boolean)
  permission_policy  (Attributes)
```